**Q: I computed my expected fallback credit straight from the refused request's cache read count and my number doesn't match. Isn't the credit just that count?**

That count is the ceiling, not the measurement. Fallback credit is the Claude Platform beta (`fallback-credit-2026-07-01`) that bills previously cached tokens as cache reads when a refused request is retried on another model. Three rules determine its size:

1. It is measured on the prompt as the fallback model (the one you retry on) counts it.
2. It never exceeds what the refused request read from its cache.
3. It values the cache at the 5-minute write price.

So the figure follows the retry model's token count, subject to the cap from the original request. It can also be zero, such as when the fallback model's cache already holds the prompt.